Showing incoming chat in an app built on the Zoom Video SDK for Web requires the text, who sent it and who it was addressed to. One payload carries all of this: the text in `message`, a string `id`, a numeric `timestamp`, a boolean `isPrivate`, and a `sender` with `userId`, `name` and optionally `avatar`. Because `receiver` can be the string `'everyone'` or a `{ userId, name }` object, a handler should check which form it got. The Zoom plugin for Claude documents the event as `chat-on-message`.

```javascript
client.on('chat-on-message', (payload) => {
  const to = payload.receiver === 'everyone' ? 'everyone' : payload.receiver.name;
  console.log(payload.sender.name, to, payload.message);
});
```